**Seeing what standing work Claude runs in a channel**

Scheduled jobs, watched channels, and other standing work that Claude carries out in a Slack channel are called routines in Claude Tag. To see which ones are set up for the channel you're in, send `@Claude !scheduled` there and read Claude's answer in the thread. Routines from other channels aren't included in that answer. Anyone who learned the earlier name can keep typing `@Claude !routines`, which gives the same result as `!scheduled`.